`workflow_run_id` on the `session.thread_created` event links a new multiagent thread in Claude Managed Agents (beta) to its workflow run. For a workflow run's thread it holds the run's ID, and for any other thread it is `null`. SDKs express that empty value as `None` (Python), `nil` (Ruby), `Optional.empty()` (Java) or `""` (Go). The field is `workflowRunId` in Java, `workflowRunID` in PHP, and `WorkflowRunID` in C# and Go.